Several employees at a video game studio report that old Claude chats vanished overnight. Samuel, the systems administrator, has been tracking settings changes in a spreadsheet by hand, and it shows nothing for that week.

The spreadsheet is unnecessary on a Claude Enterprise plan. All retention-related actions and changes are tracked automatically in audit logs. These logs let an organization monitor two things: changes to retention settings, which control how long chats and projects are stored, and data deletion events. Samuel can check them for a recent settings change, since saving a new period immediately deletes data outside it, and for scheduled deletions, which occur at midnight UTC. The logs help explain what happened, but the deleted chats themselves are permanently gone.